Two conditions must be met before a principal on Claude Platform on AWS can retrieve the organization-wide audit log with its access transparency events. First, the organization has to set up the Compliance API; until then the route answers with an error. Second, IAM has to allow the request. The log is called the Activity Feed, it is served at `GET /v1/compliance/activities`, and the IAM action to allow is `aws-external-anthropic:ListComplianceActivities`, which is account-scoped and uses `Resource: "*"`.